To get an email reply that reads in their own voice, a Claude user can describe what they want to say and receive a draft in return. The draft is meant to arrive in a state that can be sent. This describe-then-draft workflow belongs to Fyxer, a plugin found in the Claude marketplace.